Grace has a custom subagent, an agent she defined herself, named `docs`. She types `docs folder has broken links, fix them` into Claude Code's agent view and finds that the `docs` subagent is running the new session, which she didn't intend.

Agent view (research preview, opened with `claude agents`) reads the prompt for routing. If the first word matches a custom subagent's name, that subagent runs as the session's main agent, even when the match is accidental. Starting with a different word avoids it: `fix broken links in the docs folder`.

When she does want a subagent, `@<agent-name>` anywhere in the prompt is the explicit form, for example `@docs`. Similarly, `@<repo>` runs the session in the mentioned repository. If one `@name` matches both a subagent and a sibling repository, the subagent takes precedence.